After switching his screen-clicking agent from Claude Sonnet 4.6 to Claude Opus 4.7, a freelance automation consultant wonders whether he is still shrinking pictures more than he has to. The quick-reference code in Anthropic's article "Best practices for computer and browser use with Claude" (May 13, 2026) keeps the image limits in two constants. `MAX_LONG_EDGE` is 1568 pixels for the Claude 4.6 family and 2576 pixels for Opus 4.7. `MAX_PIXELS` is 1.15 megapixels for the 4.6 family and 3.75 megapixels for Opus 4.7. An image exceeding either limit is downscaled internally, so both must be respected. The code ships with the 4.6 values:

```python
# 1568 for 4.6 family, 2576 for Opus 4.7
MAX_LONG_EDGE = 1568

# 1.15MP for 4.6 family, 3.75MP for Opus 4.7
MAX_PIXELS = 1_150_000
```

For Opus 4.7 he raises them to 2576 and 3.75 megapixels.